**How does AIKKA work, step by step?**

AIKKA is a smartphone voice survey tool that Pacific Community Ventures (PCV), a community lender, built more than three years before the Claude case study about it. Clients who opt in are asked open-ended questions and answer by speaking, in their native language, for up to five minutes at a time. An engine then transcribes every response. Claude takes the transcript and tags it for sentiment, emotion and theme; PCV runs AIKKA on Claude Opus through the API. Those tags feed a dashboard, which updates as answers arrive.